The Autodesk Product Help MCP Server, which underlies the Autodesk Product Help plugin on the Claude marketplace, exposes two tools to AI agents. Their names, as shown in the marketplace listing, are:

```
get_available_products
search_help_content
```

Together they make up the full tool list for this read-only interface to Autodesk's official product documentation.